`client.Files.Download(file.ID)` fetches one file of a Claude Managed Agents session (beta) in the C# SDK. Files where `file.Downloadable != true` are skipped first. The download's `ReadAsStream()` gives a stream that is copied into a local file.

```csharp
await foreach (var file in files.Paginate())
{
    if (file.Downloadable != true) continue;
    using var download = await client.Files.Download(file.ID);
    await using var target = File.Create(Path.Combine(outDir.FullName, file.ID));
    await (await download.ReadAsStream()).CopyToAsync(target);
}
```

Here `files` is the session's file listing from `client.Beta.Files.List`, and `outDir` is a local directory.